Before a Linux Meeting SDK bot can join a Zoom meeting, it needs three things saved: the meeting number, the password and the start time. Without them there is no way forward, so a failed REST call means the bot should abort. The partner-built Zoom plugin's bot guide obtains them in Step 1 by sending a bearer-authenticated GET request to `https://api.zoom.us/v2/meetings/{meetingId}`, whose sample response is:

```json
{
  "id": 1234567890,
  "topic": "Team Standup",
  "start_time": "2026-02-09T15:00:00Z",
  "password": "abc123",
  "pmi": false
}
```